An engineering manager is deciding whether her test automation group should connect their testing platform to an AI assistant. Before anyone installs anything, she wants a short account of what the connection is supposed to offer.

The Claude plugin marketplace listing for Cucumber Studio MCP, a Model Context Protocol (MCP) server for the Cucumber Studio testing platform, gives that account. According to the listing, the features include project management, scenario browsing, access to reusable test steps, and test execution monitoring. The same description says these come "with comprehensive error handling and type safety". Those points are the listing's own claims about the server, so the manager can treat them as its stated scope: four feature areas covering projects, scenarios, shared steps and executions, along with a claim about how errors and types are handled.